On a language school's sign-up page, the only button reads "Submit". The school's director suspects the word tells visitors nothing, and she is looking for a rule for rewriting it.

A button or line that asks the reader to act is a call to action (CTA). The `content-creation` skill in Anthropic's marketing plugin, found in the knowledge-work-plugins GitHub repository, sets out principles for wording one. The first is to use action verbs, and it lists "Get", "Start", "Download", "Join", "Try" and "See". The second is to be specific about what happens next. The skill's own comparison is that "Start your free trial" is better than "Submit".

For the director, the method is to begin the button text with one of those verbs and then name what the visitor receives or does next, such as joining a particular class.